Version numbers on Anthropic's Python client for the Claude API are a useful signal of compatibility, though not a perfect one. Some backward-incompatible changes are allowed to appear in a minor version rather than waiting for a major one, such as changes that affect only static types. Apart from such exceptions, the `anthropic` package generally keeps to SemVer conventions, as defined at https://semver.org/spec/v2.0.0.html.